**I'm new to this. Our company has Claude Team, and someone said the owner enabled "computer use." What does Claude actually do once that's on?**

Once a Claude Team or Enterprise organization turns on computer use, Claude takes screenshots and works in apps through Claude Desktop on Mac or Windows. The apps it works in are the ones each member approves. Two parties are therefore involved: the organization enables the feature, and then you, as an individual member, approve the apps that Claude can work in. Anthropic announced the feature for these plans on November 20, 2026 as a beta with a gradual rollout.